Reading the sign-in logs for his property-management company's Claude connector, Malik finds a permission in Claude's request that he never put in his MCP server's response: `offline_access`. He suspects a bug in his own code and starts searching for the string.

Claude added it. When a remote MCP server's authorization server (the service where users sign in over OAuth) lists `offline_access` under `scopes_supported` in its metadata, Claude appends that scope to its request in order to obtain a refresh token, the token used to renew access later. The deciding document is the authorization server metadata. It is separate from the protected resource metadata, whose own `scopes_supported` list supplies Claude's default scopes when the `401` response has no `scope` parameter in `WWW-Authenticate`. Malik opens his authorization server's metadata, finds `offline_access` listed there, and stops looking for a bug.